Zero is a real value on the wire for one group of request fields in the Anthropic Go SDK. If a field is a required primitive (`int64` and `string` are examples) or a required `time.Time`, its zero value is serialized rather than skipped. You can recognize the group by its tag: `api:"required"` is present and `omitzero`, which would leave a zero out, is absent.

```go
p := anthropic.ExampleParams{ // illustrative types
	Point: anthropic.Point{
		X: 0,                // required: sent as 0
		Y: anthropic.Int(1), // optional: sent as 1 because it was set
	},
}
```